**I stripped the prefixes off IDs before saving them, and now marketplace requests fail. Should my error handler treat that as "not found"?**

No, it is a malformed ID. The Claude Enterprise Plugins API returns `400` when a `marketplace_id` lacks the `marketplace_` prefix, so store and send the full value, such as `marketplace_01VbNcMxZaSdFgHjKlQwErTy`.

A `404` is a separate case: the ID has the right prefix, but it either does not resolve or belongs to another organization. Handle `400` by fixing how you build the ID. For `404`, list your organization's marketplaces with `GET /v1/organizations/plugin_marketplaces` (scope `read:plugins`) and confirm that the ID appears in the results.